To get selectable, copyable text out of a scanned PDF or an image, the Claude marketplace offers a plugin whose stated job is to "Turn scanned PDFs and images into searchable PDFs with selectable, copyable text." That plugin is called GetSearchablePDF. Its maker is Superdocs, and its marketplace page marks it as "Anthropic verified".